Two days before shipping a Windows video-interview tool, a release manager asked whether the method and event names in the code still matched the version of Zoom's library they were bundling. The code had been written months earlier.

The Video SDK Windows preflight runbook in the Zoom plugin for Claude (repository anthropics/knowledge-work-plugins) addresses this in one line: "SDK/API names can drift by version; validate current names against docs/raw-docs before release." Names that were right for one Zoom Video SDK version may differ in another, so the check belongs before release. The runbook points to the official docs at https://developers.zoom.us/docs/video-sdk/windows/ and https://marketplacefront.zoom.us/sdk/custom/windows/, and to raw docs in the repository:

```
raw-docs/developers.zoom.us/docs/video-sdk/windows/
raw-docs/marketplacefront.zoom.us/sdk/video-sdk/windows/
```

The team compares the names in their code against those before signing off.